An advisor's client, Marta, manages her mother's finances under a power of attorney. When the custodian is searched for Marta's household, the mother's account comes up. The advisor might want it in this review, or might not, and wonders how it will be raised.

Anthropic's Claude for Financial Advisors plugin handles this in its rules for account-only systems such as custodians. When the name search turns up an unconfirmed account with a tie to the household, such as one where a household member holds a power of attorney, Claude is told to mention it in its reply to the advisor rather than in the household's figures or documents. The reply gives the person's role and asks whether the account belongs in this review. Only if the advisor says it does will the account join the confirmed set, the accounts the read is sent with.